`time_bucket_width` changes how rows are split in Claude's Usage and Cost Analytics API (beta), and it leaves their order alone. Rows stay ranked by the `order_by` metric across the whole range, largest first unless `order=asc` reverses it. Adding `order_by=time` returns one bucket after another. The newest bucket leads by default, `order=asc` puts the oldest first, and the largest rows lead within each bucket.

```text
time_bucket_width=1d&order_by=time&order=asc
```